`_summary.md` is a file found in each semester folder under `handoffs/` in the legal-clinic plugin, part of Anthropic's claude-for-legal GitHub repository. It is a cross-case rollup that shows what transitions at the end of the semester and from whom to whom. Next to it in the folder is one `[case-id].md` handoff memo per active case.

```
[YYYY-semester]/
├── _summary.md
├── [case-id].md
└── ...
```